Priya maintains a payments service and spends her day in Claude Code, but every code review, failed build and bug report sends her back to a browser tab for her team's GitLab server. She wants to know whether she can handle that work without leaving her coding session.

The GitLab plugin in the Claude plugin marketplace is built for this. It is a GitLab DevOps platform integration that connects Claude Code directly to a user's GitLab instance. Through it, repositories, merge requests, CI/CD pipelines, issues and wikis can be managed from within the Claude Code workflow. Its listing describes it as giving "full access to GitLab's comprehensive platform." Priya installs the plugin and authenticates with her GitLab account, after which she can reach those five areas of her projects from Claude Code.